Each configuration question in Claude Code maps to its own inspection command. To learn which allow and deny rules apply right now, after resolution, run `/permissions`. For the settings sources that are active, and whether managed settings are among them, use `/status`. Whether an MCP server is connected, and in what state, is answered by `/mcp`. The hook configurations that are currently active are displayed by `/hooks`.